**Is This a Job for `/hiring-review`? A Scope Guide**

`/hiring-review` is a skill, meaning instructions that Claude follows, in the employment-legal plugin of Anthropic's claude-for-legal GitHub repository. It is meant for requests such as "review this offer" or "can we use a non-compete here." The skill sets four explicit limits, and each one determines where a task should go.

**An offer letter needs to be written.** Drafting falls outside the skill. `/hiring-review` takes an offer letter and reviews it.

**Someone must decide whether to hire the candidate.** That decision is not made by the skill, which checks the paperwork only.

**A quick answer is wanted on whether a covenant is enforceable or a role is exempt.** The skill tells Claude not to recite restrictive-covenant rules or exemption rules from memory. A restrictive covenant is a term such as a non-compete, and exemption refers to classifying a role as exempt or non-exempt. Any call that depends on the jurisdiction is to be grounded in researched sources that are cited and verified for currency.

**The employee will work somewhere the company has not hired before.** When the state or country is absent from the jurisdiction table in the plugin's CLAUDE.md, the skill flags that research is needed. It does not research that new jurisdiction in depth by itself; the gap is filled through the `wage-hour-qa` skill or outside counsel.

Within those limits, the skill checks jurisdiction, classification, restrictive covenants and background check compliance, and its output gives an overall call of "Clear to send," "Changes needed" or "Escalate." The plugin's README describes every output as a draft for attorney review, not a legal conclusion.